Most general-purpose AI deployments were not designed to clear the compliance bar that applies in life sciences, in Anthropic's view. That bar is set by frameworks like the EU AI Act, GxP and 21 CFR Part 11, which Anthropic lists as examples. The claim appears on claude.com, on the page Anthropic calls the Life sciences AI adoption index.